## The file object schema for Claude connector uploads

The file object is the schema of an MCP tool argument marked with `x-mcp-file`, through which Claude describes a user's file under the experimental `io.modelcontextprotocol/files` extension. Its `properties` and `required` are meant to be copied as they are:

```json
"properties": {
  "id": { "type": "string", "minLength": 1, "maxLength": 128 },
  "name": { "type": "string" },
  "mimeType": { "type": "string" },
  "size": { "type": "integer", "minimum": 0 },
  "digest": {
    "type": "object",
    "properties": {
      "algorithm": { "const": "sha-256" },
      "value": { "type": "string" }
    },
    "required": ["algorithm", "value"]
  }
},
"required": ["id", "mimeType", "size"]
```

After a change to them, Claude might not recognize the argument. Calls that set it then don't reach the server, or don't declare `upload`.